**Our SPIRE OIDC Discovery Provider is internal only. I assumed that rules out federating with the Claude API, since Anthropic has to call the issuer URL. Is that right?**

No. Workload Identity Federation has an `inline` mode that works when the provider is not reachable from the public internet. Fetch the JSON Web Key Set (JWKS) yourself:

```bash
curl https://oidc-discovery.prod.example.com/keys
```

Take the contents of the `keys` array in the response and register the federation issuer with `"jwks": {"type": "inline", "keys": [...]}`.

In `inline` mode, Anthropic never tries to connect to `issuer_url`. The value is only compared against the `iss` claim in the JWT-SVID, the signed token your workload presents. Keeping the inline keys current as SPIRE rotates them becomes your job.